Upgrading the firmware or app on a Zoom Phone Appliance (ZPA) is listed under `device:write:zpa_os_app:admin` and `device:write:zpa_os_app:master` in the granular OAuth scopes reference of the Zoom plugin for Claude. The other ZPA tasks likewise appear only in `:admin` and `:master` forms. Version info uses `device:read:list_zpa_versions`, assignment to a user or common area uses `device:write:zpa_device`, deletion by vendor and MAC address uses `device:delete:zpa_device`, and appliance settings by user ID use `device:read:user_setting`. All carry the `device` prefix.